Devon's recipe-scaling tool calls Claude Haiku 4.5 through the Claude API. He wanted just a little reasoning, so he allowed 500 tokens for it and got a 400 error. He then set the reasoning allowance and the response limit both to 2,000 and got a 400 error again.

Both failures come from the limits on `budget_tokens`, the thinking budget of extended thinking (thinking type `"enabled"`, a deprecated setting). The minimum is 1,024 tokens, and anything smaller returns a 400 error. When thinking isn't interleaved between tool calls, the budget also has to be strictly less than `max_tokens`. An equal value fails just as a larger one does.

Devon's first request broke the minimum and his second broke the maximum. A `budget_tokens` of 1,024 with a `max_tokens` of 2,000 satisfies both rules.